The Enterprise AI Transformation Guide for Life Sciences from Anthropic warns that successful pilots create momentum but that momentum alone won't scale adoption. It advises designing pilots that reveal possibilities beyond their immediate scope. The guide gives two examples of what it calls cross-pollination: when research succeeds with literature synthesis, clinical teams start imagining documentation applications, and when drug safety demonstrates adverse-event pattern detection, regulatory affairs envisions faster submission preparation.